**Incident review (illustrative): the command that waited for input**

**System.** A service gives `claude-opus-5-6` the Claude API bash tool, version `bash_20250124`. The service owns one long-lived bash process. After each command it echoes a sentinel, a unique marker line, and reads output until that line appears.

**What went wrong.** One requested command paused for keyboard input. It never completed, the sentinel was never printed, and the read loop waited indefinitely, leaving the persistent session unusable for later commands.

**Why diagnosis was slow.** The service wrote its log entry only once a command had finished, so the hung command left no trace. Entries for earlier commands named neither the person nor the tool call involved.

**Corrective actions.**

1. *Attach a deadline to every command.* A command that never ends blocks the session forever unless a time limit interrupts it.
2. *Clean up fully on expiry.* Stop the shell along with each process the command launched, then restart the session.
3. *Tell Claude.* Send the timeout back as a failed tool call:

```json
{
  "type": "tool_result",
  "tool_use_id": "toolu_01A09q90qw90lq917835lq9",
  "content": "Error: command did not finish within 30 seconds",
  "is_error": true
}
```

4. *Record twice.* Pass all commands through a single wrapper that writes the command to the log ahead of execution and the output after completion. A hang or a broken session then still shows what was attempted.
5. *Make records traceable.* Add the identifiers that connect a record to its request in the application, for instance the end user and the `tool_use_id`.